An IT consultancy is building an activity-reporting tool for two clients, and its onboarding form has one field labeled "key". The first client's admin works only in claude.ai, the second only in the Claude Console, and both ask where the key comes from.

They need different answers, because the Compliance API uses two key types. The Claude product an organization uses decides which one it creates.

| Key type | Who creates it | Where |
| --- | --- | --- |
| Compliance Access Key | Primary owners and organization owners | claude.ai |
| Console Admin API key | Organization admins | Claude Console |

The consultancy rewrites the form to ask first which product the client uses. A Claude Enterprise client is sent to a primary owner or organization owner for a Compliance Access Key. A standalone Claude Console client on the Claude API is sent to an organization admin for an Admin API key.